A cloud administrator reviewing a colleague's plan asks which identity will be calling the models once Claude Code traffic flows through Claude apps gateway on Google Cloud. The colleague had thought of using his own login.

The Google Cloud example deployment gives the gateway a dedicated service account instead, with `roles/aiplatform.user` as its permission to call Google Cloud's Agent Platform:

```bash
gcloud iam service-accounts create claude-gateway --display-name="Claude apps gateway"
SA="claude-gateway@${PROJECT_ID}.iam.gserviceaccount.com"

gcloud projects add-iam-policy-binding "$PROJECT_ID" \
  --member="serviceAccount:${SA}" --role="roles/aiplatform.user" --condition=None
```

How the account reaches the container depends on the compute choice. On Cloud Run it is attached directly to the service, and on GKE it is bound via Workload Identity. The role is not the only requirement: the Claude models must also be enabled for the project in Model Garden, which the administrator adds to the plan as a separate step.